**Delete File: the 200 response (Claude API)**

Delete File, the `DELETE /v1/files/{file_id}` endpoint in the Claude API's beta reference, answers a successful call with HTTP status 200 and a short JSON body. An example body is:

```json
{
  "id": "file_011CNha8iCJcU1wXNR6q4V8w",
  "type": "file_deleted"
}
```

Here `id` identifies the file that was deleted, and `type` is the deleted object type, which is always `"file_deleted"` for a file.